**Q: If I run a plain `cargo add anthropic` without choosing any features, what actually gets switched on?**

Three Cargo features of the Anthropic Rust crate (a public beta) are on by default. The first, `rustls`, gives the default HTTP client TLS through rustls, using aws-lc-rs as the crypto provider, and it also turns on the `reqwest` feature that supplies that client. The second, `log`, passes the crate's events on to the `log` crate when no `tracing` subscriber has been installed. The third, `managed-agents`, enables the Managed Agents methods of `client.beta()`. Other features, such as `admin`, `http2`, `schemars` or the cloud platform clients, are not defaults and have to be requested.